**I want to show a spinner while Claude is responding and remove it when the reply is over. Which stream events mark the very start and the very end?**

Use `message_start` and `message_stop`. In a Claude Messages API stream, `message_start` fires once at the beginning and contains the message metadata. Its counterpart `message_stop` fires once at the end and signals that the message is complete. In TypeScript, with `stream` from `client.messages.stream()`:

```typescript
for await (const event of stream) {
  if (event.type === "message_start") console.log("started");
  if (event.type === "message_stop") console.log("complete");
}
```

Don't mistake `content_block_stop` for the end of the reply, since it only says that one content block has finished. A stream can also be interrupted and leave you with incomplete content, so handle that case too.